Join with retry is the second stage of the bot flow in the Zoom plugin's Meeting SDK Bot (Linux) guide. An OBF token, which lets a bot join a Zoom meeting "on behalf of" a user, requires the owner to be present. The bot therefore repeats its join attempt at a configurable interval until the owner joins. A circuit breaker ends the retries after a set number of attempts.